**Calls that die when the connection closes**

Users of Leila's inventory server report that Claude Code sometimes stops mid-task with this error:

```
connection closed before the tool call was answered
```

They've been asking Claude to try again by hand. Leila's server is an HTTP server that uses the Model Context Protocol (MCP), and the failing calls were still pending when the connection closed.

Claude Code can repeat such a pending call once, on a new connection, when the call goes to an HTTP server or a claude.ai connector. The server author's part is to mark the tools that are safe to call twice. A call that Claude Code doesn't repeat can fail with the error above.

Leila reviews her tools and, for each safe one, sets `idempotentHint` or `readOnlyHint` to `true` under `annotations` in its `tools/list` entry. Tools where a second call would do harm stay unmarked.